Helen supports a small engineering team, and two tickets landed in her queue with the same complaint: Claude Code won't add its shortcut to Zed. The pasted errors look alike, so she nearly merged them.

They come from different steps of Claude Code's `/terminal-setup` command.

`Couldn't back up your Zed keymap; not modifying it.` means Claude Code couldn't copy `keymap.json` to a `.bak` backup beside it, so it changed nothing.

`Couldn't update your Zed keymap, so it was left unchanged.` means the merged result didn't verify as a valid keymap carrying the binding, so Claude Code discarded it instead of writing. A keybinding block with a duplicated key can cause this.

Either engineer can copy the printed block into the top-level array of `keymap.json`, at the path the message names:

```json
{ "context": "Terminal", "bindings": { "shift-enter": ["terminal::SendText", "\u001b\r"] } }
```